`/login` in Claude Code restores the provider-side sign-in that is removed when an Enterprise Admin Console organization sign-in ends. At that point Claude Code also drops the developer's sign-in to the organization's gateway or Amazon Bedrock proxy, or their in-app Google, Workforce Identity, or Entra ID sign-in. Developers who use VS Code take a different step if that sign-in goes through the organization's identity provider, Google, or Microsoft Entra ID. They run this command in a terminal instead:

```
claude auth login --organization-gateway
```